Marcus started a long data migration through Claude Code yesterday. Today he opens a fresh session and asks how it went, and nothing there is tracking it. He considers a quick scripted resume with `claude -p "<prompt>"` instead.

That won't help either. The migration is an MCP task, a long job that a Model Context Protocol (MCP) server runs itself, available in Claude Code v2.1.304 or later. Three kinds of session or run don't follow an existing task: a new session, one started with `--fork-session`, and a resume inside a one-shot `claude -p "<prompt>"` run.

To follow the migration, Marcus goes back to the session that has it. He can attach to that session, resume it interactively, or resume it with `--input-format stream-json`.